**Turning off Claude Code's built-in git guidance**

*We wrote our own skills for commits and PRs, and I'd rather Claude Code not feed Claude its own commit rules on top. Is there a switch?*

Yes. Set `includeGitInstructions` to `false` in a Claude Code settings file:

```json
{
  "includeGitInstructions": false
}
```

The key is a Boolean that defaults to `true`. It works in any settings file: user (`~/.claude/settings.json`), project (`.claude/settings.json`), local (`.claude/settings.local.json`), or the managed settings your organization deploys.

Be aware that `false` removes two things together. Claude loses the built-in commit and pull request workflow instructions, and it also loses the git status snapshot, meaning the branch, main branch, `user.name`, `git status` output and recent commits read when a conversation starts.